Mateo's research plugin for Claude Code sends free-form queries to a library catalog, and he can't predict them well enough to write a canned reply for each.

A mock file in `claude plugin eval` (Claude Code v2.1.269 or later) replaces an MCP tool, and setting `type: agent` makes the judge model, chosen with `--judge-model`, answer as the server from instructions in the body:

```markdown
---
type: agent
---

Answer as a library catalog. Return three titles that match the query.
```

Each answer is a model call, so the output varies between runs and changes if Mateo switches judges. Calls to agent mocks also share one budget per run, equal to four times the case's `max_turns`. With `max_turns` at 10, the budget is 40 calls, and a call past it aborts the run with score 0.